**Design note: tracking the lifecycle of external key configs**

Our admin tool lists the external key configs (`BetaExternalKey` objects) that the organization creates with the Claude API's beta Create External Key endpoint. Each config points to a CMEK (customer-managed encryption key) in an outside KMS. Four platform rules shape the design.

*Scope.* A config belongs to the organization, and Workspaces attach to it. The tool therefore shows configs in one organization-level list.

*Provider fields.* After any workspace references a config, the provider fields are effectively immutable, since existing encrypted data depends on the config for decryption. The creation form asks the operator to confirm the `provider_config` values, and the tool displays them as fixed once a workspace references the config.

*Status.* The status column mirrors `attachment.type`, which is either `"attached"` or `"unattached"` and says whether any workspace uses the config to encrypt its data. Live and archived workspaces both count, because archiving leaves the data encrypted under the config. Deleted workspaces do not count. The tool never derives status from the number of live workspaces. Only attached configs take part in the encryption path, while unattached ones are inert and can be deleted, so only unattached configs are flagged as cleanup candidates.

*Region.* The `geo` field is the data residency geo, which selects the region where the key is used. It is optional at creation and `us` is the sole supported value, so the form offers no other choice.